A developer maintaining an internal tool for a furniture retailer wrote a script that checks the organization's Access Transparency log, prints a result, and discards everything. He assumed he could ask later for last month's signed statement and compare then.

That plan fails. The transparency log (beta, available to eligible Access Transparency customers through the Compliance API) publishes checkpoints, signed statements that commit to every entry so far, and the API never serves historical ones. A consistency proof also has a fixed destination: the most recently published checkpoint.

The script should therefore store each checkpoint it receives. On a later run it passes the stored tree size as `from` to `GET /v1/compliance/transparency_log/consistency?from={size}` and checks that the latest checkpoint in the response extends the saved copy.